A drone-survey mapping company has been passing screenshots of its Claude security review around in chat, because nobody is sure who may open or edit it. Access to the Security posture page in claude.ai comes in three tiers, so each person can get only what their job needs.

- **Can view**: sees the page and nothing more.
- **Can manage**: sees the page, attests on it, and clears attestations.
- **Owner**, **Primary owner**, or a custom role with **Owner access**: does all of that and also turns the page off and on.

**Can view** and **Can manage** are settings in the **Security posture** row of a custom role's **Admin permissions** tab, where that row exists. Custom roles reach the page only for members whose role type is **Custom**. Every tier requires that Security posture is available to the organization.